A weather tool in a Java agent can be invoked with unusable arguments even though the Anthropic Java SDK is running the tools for Claude. The streaming tool runner leaves out only calls that were truncated by `max_tokens`; calls carrying invalid JSON go through to the tool, so the check has to sit in the tool's own code. This mode, which streams the reply as one `StreamResponse` per turn without giving up automatic tool execution, is started with `toolRunner.streaming()`.